**`anthropic_beta_deployments` (Terraform data source)**

`anthropic_beta_deployments` is a data source in the Anthropic Terraform provider, published as `anthropics/anthropic` and currently in public beta. It lists Claude Managed Agents deployments and exposes them through `items`, a read-only attributes list. None of its arguments is required. The seven optional arguments are `agent_id`, `betas`, `created_at_gte`, `created_at_lte`, `include_archived`, `max_items` and `status`, so an empty block is a valid configuration.

```hcl
data "anthropic_beta_deployments" "all" {}

output "deployments" {
  value = data.anthropic_beta_deployments.all.items
}
```